# Case study: building a per-user activity view

An engineer at a Claude Enterprise customer wanted one internal page showing, for a chosen user, recent events and related work in Claude. She drew on three parts of Anthropic's Compliance API.

**Events.** She began with the Activity Feed at `GET /v1/compliance/activities`, which opens to any key holding `read:compliance_activities`. A chat-creation event gave her fields to join on. This excerpt omits `id` (an `activity_...` value), `organization_id`, `organization_uuid`, and the actor's `ip_address` and `user_agent`:

```json
{
  "created_at": "2026-04-10T08:09:10Z",
  "actor": {
    "type": "user_actor",
    "email_address": "user@example.com",
    "user_id": "user_01TuVwXyZaBcDeFgH2JkLmN4"
  },
  "type": "claude_chat_created",
  "claude_chat_id": "claude_chat_01CdEfGhJkMnPqRsTuVwXyZa",
  "claude_project_id": "claude_proj_01KGp4eZNug9ri4kE35RSppq"
}
```

**People.** For the user picker she turned to the directory endpoints, which list organizations, users, roles, and groups. Her key covered the parent organization, the tenant's top-level container, so results spanned the linked claude.ai organizations and the linked Claude Console organizations.

**Work product.** Chats, files, projects, project attachments, and sessions belong to the content endpoints, and these return Claude Enterprise data only. The event identified a chat through `claude_chat_id`, while the chat itself was a matter for the chat endpoints. Both the directory and content calls needed a Compliance Access Key with the relevant scope.

A colleague then asked about Claude Code activity on laptops. Transcripts from users' machines come from the local session endpoints, which cover Claude Code along with Cowork, Claude Science, Claude for Microsoft 365, Claude in Chrome, and the Claude add-ins for Google Docs, Google Sheets, and Google Slides. She added a note to the page that capture happens while a user is signed in with a Claude Enterprise account.